The treasurer of a nonprofit that runs a grant-writing helper asks to see charges for just-created project areas. The administrator opens a member list in the Claude Console, looks for a view-costs role to hand out, and finds that it cannot be given.

On Claude Platform, the Workspace Billing role, which views workspace billing information, cannot be assigned manually. It is inherited: a member who has the organization billing role automatically receives Workspace Billing access to all workspaces. The fix is therefore at the organization level. Once the treasurer holds the organization billing role, every workspace is covered.

One other organization role carries over the same way. Organization admins automatically receive Workspace Admin access, which manages workspace settings and members, in all workspaces. This is why the administrator can already manage the new workspaces without being added. Organization users and developers inherit nothing of the kind and are added to each workspace explicitly.